Suppose a person logs in to an app with a Claude account, and the email address is the same as one on an existing account in that app. Whether and how to match or merge the two is the developer's decision. The address counts as verified only when Claude has marked it so. Both points apply to Sign in with Claude, which is in beta.